Two weeks ago, a fleet-dispatch agent copied a webhook signing secret into its long-term notes. The note has since been rewritten, yet the secret still shows up in the earlier snapshot. The team wants that text gone without losing the record of the edit.

Redaction is the tool for this in Claude Managed Agents memory stores (beta). Each change to a memory leaves an immutable memory version, and redacting a historical version scrubs its content while keeping the audit trail of who did what and when. It is intended for compliance workflows: removing leaked secrets or PII, or fulfilling user deletion requests. In Python:

```python
client.beta.memory_stores.memory_versions.redact(
    version_id,
    memory_store_id=store.id,
)
```

Here `version_id` identifies the old snapshot. One limit applies: the version that is the current head of a live memory can't be redacted. This note was already rewritten, so the old version qualifies.